Claude's Microsoft 365 connector makes server-side requests beyond the browser sign-in a member sees. Claude's servers exchange that sign-in for access tokens, and later exchange the tokens for Microsoft 365 access on the member's behalf. In Anthropic's testing, Microsoft Entra evaluates Conditional Access policies against these requests as coming from Anthropic's outbound IP addresses. The requests identify the member and carry the device recorded when the member connected, not their current device or network. A policy can therefore accept the member's own sign-in and block the connection a moment later or days later.